**Q: A `Bash` call in my Python Agent SDK session had `timeout` set to 3600000 for an hour-long build, but the limit that applied was ten minutes. Why?**

The command ran in the foreground, where `timeout` is capped at 600000 ms (ten minutes) by default and higher values are clamped to the cap. Background commands follow different numbers. With `run_in_background` set to true on Claude Code v2.1.285 or later, `timeout` becomes the background time limit: it is 1800000 ms (30 minutes) when omitted and is capped at 7200000 ms (two hours) unless that cap is raised. On those versions, this `Bash` input gives the build an hour:

```python
{
    "command": "make build",
    "timeout": 3600000,
    "run_in_background": True,
}
```